**Design note: owning the key for a Claude Platform workspace**

*Context.* Our team plans to use customer-managed encryption keys (CMEK) on Claude Platform. We create a key in our own cloud key service, and Anthropic uses it to encrypt certain data that Claude stores at rest. This note records what we gain and what we take on.

*What we control.* The key remains ours. Rotation is our action, we can audit the key's use, and we can take away Anthropic's access.

*Disabling.* When we disable the key, Anthropic loses the ability to decrypt the protected data within about an hour. Our runbook should use that figure and should not describe the effect as instant.

*Deleting.* If the key is deleted, Anthropic has no way to recover the data under it. We propose to limit who can delete the key and to require a second reviewer for that action.

*Retention.* On Claude Platform, a workspace with a key must retain data. We will confirm that this fits each workspace before choosing it for a key.

*Permanence.* We get one choice of key, because after attachment it can't be removed or replaced. The review of which key to use has to finish before the attach step.

*Owner.* Setup on Claude Platform requires the Organization Admin role, so one of our Organization Admins will carry it out.